The bill for last week's eval of a résumé-feedback tool came in at triple the estimate, because a file pattern had picked up an old folder of test cases. The developer has since been counting files by hand before each run.

Eval hill-climbing, where a Claude-powered app is changed and re-scored on a fixed eval round after round, replaces the hand count with a resolved-scope gate. Before the full pass begins, the runner prints what it actually resolved: case count × reps × model × estimated cost, where reps are the repeated runs of each case. The developer compares that printout with the approved plan. When a dry run resolves a case count different from the plan's, the pass stops there. The mismatch is not a warning to note and move past.